**Prototype's done and it runs on the OpenAI SDK pointed at Claude. Next up is a launch, plus answering questions over PDFs with citations. Keep building on what we have, or rewrite the client?**

Move to the native Claude API for the launch. Your prototype is using Anthropic's OpenAI SDK compatibility layer, which accepts OpenAI-style requests and serves them with Claude models. Its main job is letting you test Claude and compare it with other models, and for most use cases Anthropic doesn't regard it as a long-term or production-ready solution.

Your roadmap points the same way. Anthropic recommends the native Claude API for the best experience and the full feature set, which includes PDF processing, citations, thinking, and prompt caching.